Forward slashes are the path separator for every file reference in an Agent Skill: `reference/guide.md`, never a Windows-style path with backslashes. Confirming this is one check before sharing a Skill for Claude. Another concerns packages: those the Skill needs should be listed in its instructions and verified as available. Availability varies by platform, because claude.ai can install from npm and PyPI and pull from GitHub repositories, while the Claude API has neither network access nor runtime package installation.